**A specialist is a full agent, kept by its `id`**

Before a coordinator agent can lead a team in Claude Managed Agents (beta), the teammates have to exist as agents. In the Claude Cookbook's sales-proposal example, `prospect_researcher`, `case_study_picker` and `pricing_modeler` are each created separately, and the Python code holds on to the `id` of the object that comes back. All three go through the same method, `client.beta.agents.create`, with `MODEL` naming the model (default `claude-opus-5`) and `BETAS` set to `["managed-agents-2026-04-01"]`:

```python
a = client.beta.agents.create(
    name=name, description=description, model=MODEL,
    system=system, tools=tools, betas=BETAS,
)
agent_id = a.id
```